**I build agent workflows a lot. Once I connect spArxx.io to Claude, the agent can set up its own account and start timestamping with no person involved, yes?**

Not quite. Connecting the spArxx.io connector, a blockchain timestamping tool in the Claude marketplace, gives your AI access to the tools, but a human still provisions the account behind the connection. spArxx.io says the requirement is deliberate, "since this registration only means something with a human behind it." The company describes the service as built for human creators and says this shows in how it is provisioned as well as in its purpose. Plan the workflow so that a person provisions the account that the agent's connection relies on.